**New to this, sorry if it's basic. With the computer tools in the Claude Messages API, what happens when a left click arrives with no position attached?**

It clicks wherever the cursor already is. The `left_click` tool in the `computer` toolset clicks the left mouse button at the specified (x, y) pixel coordinate, and when `coordinate` is omitted it clicks at the current cursor position instead. The tool's input type is `ComputerLeftClickInput`. That input sits in the `input` field of a `ComputerLeftClickToolUseBlock`, the object that represents the call, which also carries `name: "left_click"` and `toolset_name: "computer"`. Code that handles `left_click` therefore has two cases to cover: a click at a given pixel coordinate, and a click at the cursor's present location.